**Have a Managed Agents session ID in `$SID`. Shell syntax to fetch it, lock it or remove it?**

The `ant` CLI targets one Claude Managed Agents session through the `--session-id` flag:

```sh
ant beta:sessions retrieve --session-id "$SID"
ant beta:sessions archive  --session-id "$SID"
ant beta:sessions delete   --session-id "$SID"
```

`retrieve` fetches the session. `archive` makes it read-only, and that change is irreversible. `delete` removes it permanently, along with its event history, container and checkpoints. Since only the first command is harmless, running it beforehand is a simple way to confirm that `$SID` holds the session you mean.

A terminal is the usual home for these calls. They are ops and inspection tasks and are typically not made from application code.